**`client.beta.memory_stores.memories.list` (Python)**

`client.beta.memory_stores.memories.list` is the Python SDK method that lists the memories in a Claude Managed Agents memory store, the beta feature for text documents that persist across sessions. Pass the store ID and a `path_prefix`, then iterate `page.data`, where every item has a `type` and a `path`. Results come back in a stable, server-defined order.

```python
page = client.beta.memory_stores.memories.list(
    store.id,
    path_prefix="/",
)
for item in page.data:
    print(item.type, item.path)
```